**Our authorization server hasn't been checking the `resource` claim so far. Can I just switch the check on and parse it as a string?**

Two things need care first. With Enterprise Managed Auth for Claude connectors (Team and Enterprise plans), the identity assertion is a signed JWT, and its `resource` claim names the MCP server the access token is meant for. When a customer's identity provider issues the assertion, it can send that claim as an array, so string-only parsing isn't enough. It can also send a value that the customer's administrator entered. For that reason, state your exact `resource` value in your setup documentation, and tell administrators before you start checking the claim.